Leave the default in place when deploying Claude Fable 5.2, and the deployment is named `claude-fable-5-2`, matching its Claude API model ID. For a model that has a Claude API alias, the default is that alias. Requests identify their target by sending the deployment name, and the model's lifecycle tracks the Claude API schedule. This is how Claude works on Microsoft Foundry.